# Design Note: Output Format for a Claude-Based Grader

**Context.** An automated grader must return a verdict that code can read. The Claude Cookbook guide "Retrieval augmented generation" (July 2, 2024) offers one recorded example, with Claude 3.5 Sonnet judging answers from Claude 3 Haiku.

**Format used in that run.** The judge replied in XML, placing free-text reasoning beside a boolean:

```xml
<content>
<explanation>...</explanation>
<is_correct>false</is_correct>
</content>
```

**Observed weakness.** The explanation is prose inside markup, and prose can contain tag names. The run logged `ERROR:root:XML parsing error: mismatched tag` on a response whose `<explanation>` referred to `<examples>`, `<thinking>` and `<answer>` without closing them. The evaluation carried on with the following question.

**Alternative: JSON through tool use.** A reference answer in the same evaluation set explains how to obtain JSON from Claude by way of a tool. It depends on three choices: give Claude a single tool, set `tool_choice` explicitly, and phrase the tool's name and description from the model's perspective. The recorded run did not test this approach for grading.

**Related mechanism: continuing a partial response.** Another reference answer, written for older Claude 3-era models, covers starting Claude's reply for it. In the Messages API, making the last message an assistant-role message caused the response to continue from that text. In the Text Completions API, the caller pre-filled the response inside the prompt string itself. Because that description dates from Claude 3-era models, a grader built on later models should not assume it still applies.